**Our lab is on a Team plan. Whose account holds my Claude Science files, and how long do they stick around?**

On Team and Enterprise plans, Claude Science files are stored in your organization's account. That covers the files you attach and the figures, tables, and other files that Claude makes. How long they're kept is set by your organization's retention policy.

Your files aren't shared with other members unless you share them, but that doesn't rule out access by the organization itself. Your organization may be able to access the files through data exports.